**Is 800-odd tokens of tool overhead on Claude Opus 4.7 plausible, or did I mess up my estimate?**

The estimate is plausible if you require tool calls. Claude Opus 4.7 has the largest tool use system prompt among the models listed in Claude API tool use pricing: 804 tokens with `tool_choice` of `any` or `tool`, and 675 tokens with `auto` or `none`. The API includes that prompt automatically when a request uses `tools`, and its tokens count toward the total cost. Neighboring versions are smaller. Claude Opus 4.6 uses 497 tokens for `auto` or `none` and 589 for `any` or `tool`, while Claude Opus 4.8 uses 290 and 410. None of these figures include your own tool definitions.